`IZoomVideoSDKShareAction` is the Zoom Video SDK object that stands for one specific share stream, and it arrives as an argument of the share callback. The Windows Video SDK guide in the Zoom plugin for Claude calls screen share subscription "fundamentally different" from video subscription. A user has a single video stream, but that same user can have several active share actions at once, a capability called multi-share. The guide's example is sharing a screen while also sharing a whiteboard.